**Planning headcount before we enable Enterprise Frontier Safeguards. When monitoring flags something, who does the follow-up work?**

Your organization does. Under Enterprise Frontier Safeguards (EFS, in beta), Anthropic continues to run automated safety monitoring, and the flagged cases it finds are called Safety Cases. Anthropic sends those Safety Cases to you, and people at your organization receive them, investigate them, and respond to them.

Anthropic Human Review is always off under EFS, so you can't leave this job to reviewers at Anthropic. That differs from Anthropic-managed storage, where the reviewer is either a small, specialized team at Anthropic or, if you turn off Anthropic Human Review through Enterprise Data Controls, your own team.